A designer wonders how an autonomous coding agent can look at the page it just built, including at another window size or from top to bottom. The Canopy build plan, from Anthropic's archived `riv2025-long-horizon-coding-agent-demo` repository, has the agent use the Playwright CLI against the running dev server, creating the folder first:

```bash
mkdir -p screenshots/issue-$ISSUE_NUMBER && npx playwright screenshot http://localhost:6174 screenshots/issue-$ISSUE_NUMBER/<name>-<hash>.png
```

A different viewport takes one extra flag:

```bash
mkdir -p screenshots/issue-$ISSUE_NUMBER && npx playwright screenshot --viewport-size="1280,900" http://localhost:6174 screenshots/issue-$ISSUE_NUMBER/<name>-<hash>.png
```

A full-page capture uses `--full-page` in the same position. Here `<name>` describes what the screenshot shows and `<hash>` is a short unique suffix. To view the result, the agent uses the Read tool on the `.png` file. The plan also requires the dev server to be running before any of these commands.